A restaurant-reservation assistant runs on a hosted browser service. To trace problems, its developer includes the session's connection URL in every tool result, and she likes replaying the provider's session recordings afterwards.

Both habits need a second look with the browser toolset, in beta in the Claude Python and TypeScript SDKs. A hosted session's connection URL can contain a key. It stays out of logs, tool results and error text, and so does the provider's API key. She removes the URL from what her driver returns and from its failure messages.

Recordings raise a different point. If the provider records sessions, each recording is another copy of everything Claude saw and typed, such as the names entered into booking forms. The provider's retention terms apply to that copy, so those terms are what she reads next.